Business-to-business (B2B) teams that want Claude's help writing LinkedIn content, putting it on a schedule and measuring its results can find a connector for that work in the Claude marketplace. The connector is Ordinal. It takes its name from a social media platform that its marketplace listing calls LinkedIn-first and built for B2B teams.